**Actions that invalidate the prompt cache in Claude Code**

Cache-invalidating actions in Claude Code are changes that can make the next request miss some or all of the prompt cache, the server-side store of request content that was already processed. They are switching models, changing effort level, turning on fast mode, connecting or removing an MCP server, enabling or disabling a plugin, denying an entire tool, compacting the conversation, accumulating many images, and upgrading Claude Code. Each can cost one slower and pricier turn. After that turn, the new prefix (the start of the request that the cache matches) is cached. Most of these actions can be avoided mid-task.